A voice assistant for a museum reads Claude's answer aloud while it is still being generated. Spoken sentences cannot be taken back, so the developer worries about what happens when a second model steps in halfway. His draft code restarts the speech from the beginning.

The restart is unnecessary. The assistant streams from `claude-sonnet-5-6` on the Claude API with server-side fallback, the beta feature (header `server-side-fallback-2026-07-01`) that retries a refused request on another model inside the same call. At a handover partway through, marked by a `fallback` content block, the fallback model continues from the text that has already streamed. Earlier text stands, nothing has to be removed, and the new `text` block is simply spoken after it.

One case differs. A final stop reason of `refusal` means that no model answered, and the app should discard the text.